**Q: Built my own skill folder. How do I get it into Claude?**

Upload it as a ZIP file. A custom skill teaches Claude your specific workflow, and once the folder follows the skill structure, the steps in the Claude app are:

1. Package the skill folder as a ZIP file.
2. Go to Customize > Skills.
3. Click the "+" button, then "+ Create skill."
4. Select "Upload a skill."
5. Upload the ZIP file that contains your skill folder.

The skill then appears in your skills list, where you can toggle it on or off. Skills require code execution to be enabled, so check that setting too.